A site reliability engineer is asked whether her team may let Claude Code work without constant approvals. Before answering, she wants to know what, if anything, inspects an action before it happens and what it looks for.

In Claude Code's auto mode, a permissions mode Anthropic introduced on March 24, 2026, that job belongs to a classifier, a check that judges each action as safe or risky. The classifier reviews every tool call, meaning each action Claude attempts such as a file write or bash command, before the call runs. It checks for potentially destructive actions, and Anthropic gives three examples: mass deleting files, sensitive data exfiltration, and malicious code execution. This review is what separates auto mode from `--dangerously-skip-permissions`, which bypasses permission checks. Anthropic notes that the classifier may still allow some risky actions, so it recommends isolated environments.